**`CLAUDE_CODE_MAX_TOOL_USE_CONCURRENCY` (Claude Code environment variable)**

`CLAUDE_CODE_MAX_TOOL_USE_CONCURRENCY` sets the maximum number of tool calls from one of Claude's replies that run at the same time in Claude Code. When the variable is unset, there is no cap. It requires Claude Code v2.1.348 or later. This example lets at most four calls from a reply run simultaneously:

```bash
export CLAUDE_CODE_MAX_TOOL_USE_CONCURRENCY="4"
claude
```